Midnight UTC is the time to wait for when risk detection has used up its spending for the day on a self-hosted Claude Managed Agents server. Past 12:00 AM UTC, either let the daily check run or start one with **Run check**. To avoid a repeat, ask an administrator to reduce the number of selected agents. You can recognize this state by "Risk detection limit reached", sometimes with **Couldn't check any sessions**.